**Q: So Anthropic's testing-strategy skill basically says to test everything, down to each getter and setter, right?**

No. The testing-strategy skill in Anthropic's Engineering plugin names things to skip, and trivial getters/setters come first on that list. Getters and setters are small methods that read or assign a value. The skill also says to skip framework code and one-off scripts.

It directs attention to five areas instead: business-critical paths, error handling, edge cases, security boundaries and data integrity. The word "trivial" is part of the advice, since the skip list covers only getters and setters of that kind. The skill's overall aim is a testing strategy that balances coverage, speed and maintenance.